Organizations on Claude Team and Enterprise, and those using the Claude desktop app on Amazon Bedrock, Google Cloud Vertex AI, or Microsoft Foundry, could run their security sensor inside the Cowork virtual machine on macOS and Windows as of November 5, 2026. Deployment went through MDM (device management) and was limited to supported vendors. The feature, in beta on that date, is endpoint detection and response (EDR) in Cowork.